Jonas set aside an afternoon to get his TypeScript MCP server for chess openings listed publicly, and he wants every account and tool ready before he begins. For the MCP Registry quickstart (the registry is in preview), he needs three things.

The first is Node.js, because the quickstart assumes a server written in TypeScript. The second is an npm account, needed only for package-based servers: the MCP Registry hosts metadata, not artifacts, so the package goes to npm first. The third is a GitHub account, because the quickstart signs in with GitHub-based authentication for simplicity. GitHub is one of multiple authentication methods that the MCP Registry supports.

If Jonas's server were available only at a public remote endpoint, he could skip the Node.js and npm prerequisites.